**A tool rule that older installs reject**

Marguerite administers Claude Desktop for a game studio. She wrote a rule for one of Claude Code's built-in tools, and some machines reported a configuration error and then began asking developers for permission before each tool.

The cause is a version difference in `builtinToolPolicy`, the managed configuration key that holds policy for built-in tools by name. In Claude Desktop v3.1623.0 (2026-10-20), it began accepting every built-in tool name that the release's Claude Code publishes, such as `CronCreate` or `LSP`. An earlier release dropped each name it did not know, with a configuration error. If no name was left after that, it asked before each tool it knew.

A policy naming only `LSP` could therefore produce both of her symptoms on an older install. Marguerite updates those machines to v3.1623.0 or later before relying on such names.